**Issuer and signing keys for Claude Tag gateway tokens**

The issuer of Claude Tag identity tokens is `https://identity.anthropic.com/agents`, and a gateway (the service you run between Claude and your internal systems) must match it exactly. Use a standard JWT or OpenID Connect (OIDC) library. The OIDC discovery document is at `https://identity.anthropic.com/agents/.well-known/openid-configuration`, and its `jwks_uri` names the JSON Web Key Set (JWKS) at `https://identity.anthropic.com/agents/jwks.json`. Accept ES256 only. When a token has an unknown key ID, refetch the key set before rejecting it.